**What are my options when Claude Sonnet 5 answers from memory instead of using the tools I attached?**

You have two levers. The first is the effort parameter, which trades intelligence against token spend. At `high` or `xhigh`, Claude Sonnet 5 shows substantially more tool usage in agentic search and coding, so check whether you are running below those levels.

Prompting is the second. Tell the model explicitly when its tools apply and how to use them properly. For neglected web search tools, state clearly why and how Claude Sonnet 5 should search, for example:

```text
Library versions change often, so your memory may be stale. Before recommending a package version, use web search, open the project's release page, and cite what you find.
```

Also confirm whether thinking is disabled, because that makes Claude Sonnet 5 less likely to reach for tools.